**I've got a couple of Claude Code sessions messaging each other, and I keep wondering: if a message never lands, does the sender even find out?**

Since Claude Code 2.1.238, the sender hears about two kinds of failure in cross-session messaging. The first is refusal. Sending to a session on the same machine that refuses inbound messages, for example one with `crossSessionInbound: "refuse"`, now reports "refused" to the sender. Earlier versions showed a silent success. The second is dropped messages. When a session's inbox drops your messages because of a rate limit or a full queue, it now tells your session, where previously the messages vanished silently.